A gym-management product needs to hand owners a monthly slide deck, a membership spreadsheet, an editable letter and a printable report. The developer has started wiring up a separate file generator for each format.

Anthropic's four pre-built Agent Skills, ready-made capabilities that Claude uses when relevant, match those outputs and are available for immediate use:

- **PowerPoint (`pptx`)** creates presentations, edits slides and analyzes presentation content.
- **Excel (`xlsx`)** creates spreadsheets, analyzes data and generates reports with charts.
- **Word (`docx`)** creates documents, edits content and formats text.
- **PDF (`pdf`)** generates formatted PDF documents and reports.

With the Messages API, he lists each Skill's `type` and `skill_id` in `container.skills`, using the identifiers above as the `skill_id`. The request must also include the code execution tool, because Skills run in its container.